**Q: Group Policy on our Windows machines may stop PowerShell scripts. I want Claude Code to refuse the delete if my hook script can't start. Possible?**

Yes. Set `onFailure` to `"block"` on the hook handler, and Claude Code denies the tool call when the script can't run. This matters because `-ExecutionPolicy Bypass` doesn't help when Group Policy blocks the script.

```json
{
  "type": "command",
  "if": "PowerShell(Remove-Item *)",
  "command": "powershell.exe",
  "args": ["-NoProfile", "-ExecutionPolicy", "Bypass", "-File", "${CLAUDE_PROJECT_DIR}/.claude/hooks/block-rm.ps1"],
  "onFailure": "block"
}
```

A Windows `PreToolUse` setup with the matcher `"Bash|PowerShell"` has two handlers, one with `"if": "Bash(rm *)"` and one with `"if": "PowerShell(Remove-Item *)"`. Put the setting on both of them.